Zero Data Retention (ZDR) does not cover event deltas, the beta Claude Managed Agents feature that previews response text while the model generates it. One exception applies: self-hosted Managed Agents under Legacy ZDR. A Managed Agents session is a stateful resource, and the transcript that belongs to it persists until you delete it, so removing a transcript takes a deletion on your part.